Where does the material for an event plan live? For Kwame, a conference coordinator, it is scattered: vendor quotes sit in a folder on his laptop, team discussion happens in Slack, and the shared schedule is in Google Drive. He wants one assistant that can reach all three places.

Claude Cowork, Anthropic's knowledge work agent, runs in the Claude desktop app. From there, according to Anthropic's June 5, 2026 article, it reads and writes local files and works across connected apps like Slack and Google Drive. That matches Kwame's setup: the quotes are local files, and Slack and Google Drive are apps Claude Cowork can work across once they are connected. Because it writes local files as well as reading them, the finished plan can be a file too. The place for him to start is the desktop app.